Most of the example templates for deploying Claude Code managed settings are tied to one operating system, with files under `macos/` for Jamf or Iru (Kandji) and files under `windows/` for Intune or Group Policy. One template is listed for any platform, and its destination is the system config directory. That file, in the community-maintained and possibly unsupported or incorrect `examples/mdm` directory of the anthropics/claude-code GitHub repository, is `managed-settings.json`.